Daniel supports several tunnels for a retail chain and has been naming certificate records himself, with labels such as "warehouse-ca-new". The labels have drifted, and he can no longer tell with confidence which certificate sits on which tunnel.

The Tunnels API of the Claude API supplies both identifiers for him. Registering a CA certificate with `POST /v1/tunnels/{tunnel_id}/certificates` returns a `BetaTunnelCertificate` object, the record of a CA certificate attached to a tunnel. Its `id` field is the certificate's unique identifier and carries the prefix `tcrt_`. Its `tunnel_id` field is the ID of the tunnel that the certificate is registered against, and tunnel IDs look like `tnl_...`. If Daniel stores that pair from each response, he no longer depends on his own labels.

These calls need the header `anthropic-beta: mcp-tunnels-2026-06-22`, since the Tunnels API is in research preview and may change without a deprecation period.